**Q: Do I need the most expensive subscription to try Claude Fable? I'm on the Free plan now.**

You need a paid plan, but not the top one. Claude Fable 5.2, Claude Fable 5.1, and Claude Fable 5 are available on every paid Claude plan: Pro, Max, Ultra, Team, and Enterprise. The Free plan doesn't include any of them, which is why they don't show up for you.

On a given plan, the three Fable models follow the same rules. What varies is how you pay. Max and Ultra include Fable models within the plan's weekly usage limits, for example, while Pro runs them on pay-as-you-go usage credits, which cover usage beyond what the plan includes.